# README: `standup`, a Rust command that summarizes a status update

`standup` sends a status update to Claude Opus 5.6 with the Claude Rust SDK and prints a typed summary. It relies on JSON outputs, the structured outputs feature that constrains Claude's response to a schema.

## Dependencies

The Claude-related crates and their features were added with:

```
cargo add anthropic schemars serde --features anthropic/schemars,serde/derive
```

This installs `anthropic` with its `schemars` feature, `schemars` itself, and `serde` with `derive`.

## Core code

```rust
use anthropic::{
    Client,
    types::messages::{MessageCreateParams, MessageParam, Model},
};
use schemars::JsonSchema;
use serde::Deserialize;

#[derive(Debug, Deserialize, JsonSchema)]
struct Standup {
    done: String,
    next: String,
    blocked: bool,
}

#[tokio::main]
async fn main() -> anthropic::Result<()> {
    let client = Client::from_env()?;
    let prompt = "Summarize: fixed the login bug, starting exports, waiting on design.";
    let question = MessageParam::user(prompt);
    let params = MessageCreateParams::builder()
        .model(Model::ClaudeOpus5_6)
        .max_tokens(1024)
        .messages([question])
        .build();
    let response = client.messages().parse::<Standup>(params).await?;
    println!("{:?}", response.parsed_output?);
    Ok(())
}
```

## Changing the output

Edit the struct. Any replacement type must keep both derives, `serde::Deserialize` and `schemars::JsonSchema`, and be named in `client.messages().parse::<T>(params)`. The SDK takes the schema of that type, transforms it, sends it as `output_config.format`, and hands back the deserialized value in `parsed_output`.

## Conventions for contributors

Import `Client` from `anthropic`, and take `MessageCreateParams`, `MessageParam` and `Model` from `anthropic::types::messages`. The async `main` runs under `#[tokio::main]`, obtains its client from `Client::from_env()?`, and builds user turns with `MessageParam::user`.

## Known gap

The code above leaves out a stop reason check. A response can end early when Claude refuses or when it reaches the token limit, which is 1024 here. Before this tool is used in automation, it should look at the stop reason first and treat the output as usable only after that.